Priya runs platform operations at a logistics firm. Her colleagues have connected several agents to outside tool servers, and she wants to see, for each server, whether its tools are switched on by default and which permission policy governs them.

The Anthropic Terraform provider (`anthropics/anthropic`, in public beta) exposes this through its `anthropic_beta_agents` data source, which returns agents in the `items` list. An agent's `tools` list can include an `mcp_toolset` entry, which identifies its server through `mcp_server_name`. Inside that entry, `default_config` is the resolved default configuration for all tools from that MCP server, so it is the server-wide baseline Priya wants.

The full path is `items.tools.mcp_toolset.default_config`, and it holds two attributes. `enabled` is a Boolean, and `permission_policy` is the permission policy for tool execution. Both are read-only, so Priya can inspect them through the data source but cannot set them there.